The supported advisor list for a Claude Haiku 4.5 executor in the beta advisor tool has 17 models. The executor does the task, and the advisor gives it strategic guidance mid-generation.

| Family | Accepted versions |
| --- | --- |
| Claude Mythos | 5.2, 5.1, 5 |
| Claude Fable | 5.2, 5.1, 5 |
| Claude Opus | 5.6, 5.5, 5, 4.8, 4.7, 4.6 |
| Claude Sonnet | 5.6, 5.5, 5, 4.6 |
| Claude Haiku | 5.5 |

A pair that isn't valid gets a `400 invalid_request_error` naming the two models.